**Q: I already have Notion connected on my own claude.ai account. Shouldn't it show up in Claude Tag's "Add a connector" dialog so I can turn it on for our Slack channels?**

No, those are two different kinds of connector. A Claude Tag connector authenticates the agent, not a person. The **Add a connector** dialog therefore lists services that Claude can hold its own credential for, and it leaves out the connectors that your organization or its members set up on claude.ai. Your personal Notion connector won't appear there.

To give Claude its own access to Notion from Slack channels, select the service in that dialog and enter a credential from a dedicated account. Your personal connector keeps working in DMs with Claude. Claude can also use a member's own connectors in a channel for that member's own tasks, after the member allows it.